**Returning to the earlier panel look in VS Code**

People who installed the Claude Code extension for VS Code fresh saw the panel open in its new look, beginning with release 2.1.339 on December 7, 2026. The change was stated for new installs. Anyone who prefers the previous appearance can open the settings and switch off one option, `claudeCode.newLook`.